Before a quarterly meeting, a private equity partner wants to know which holdings could be sold, a review her team usually assembles by hand. Claude Academy illustrates this case with Claude's Databricks connectors and the prompt: "Which portfolio companies are ready for exit? Show valuation ranges and expected returns based on current market multiples."

Claude might proceed like this:

1. Use Genie (plain English to SQL) to identify companies held more than 3 years and retrieve their latest financials.
2. Call `calculate_normalized_ebitda()` for each company to apply private equity adjustments.
3. Run `compute_portfolio_irr()` for internal rate of return and money-on-invested-capital.
4. Use Genie to query market comparables and apply sector multiples to normalized EBITDA for valuation ranges.

Both functions are the example firm's own Unity Catalog functions, the custom logic an organization creates in Databricks. Another firm would use the functions its own team has built.